For a meetup talk about her houseplant-care agent, a developer is building a slide that lists each Claude Platform feature she used alongside its basic properties. The row for the per-job dollar limit has an empty cell under "HIPAA," and she wonders whether a small add-on has its own status.

The limit is a session budget, a hard spend ceiling in Claude Managed Agents, and it shares the status of the product around it. Managed Agents is not eligible for HIPAA, and that applies to all of its sub-features, session budgets among them. The cell should read "Not eligible."

Her row can also record that session budgets are in beta on every model and require the beta header `managed-agents-2026-04-01`. The applicable endpoints are `/v1/agents`, `/v1/sessions` and `/v1/environments`.